Domain filter entries, the strings in `allowed_domains` or `blocked_domains` on the Claude API's web search and web fetch tools, have two format rules. First, leave out the HTTP or HTTPS scheme, so `example.com` is right and `https://example.com` is not. Second, the wildcard `*` may appear in the path after the domain and nowhere in the domain itself. That makes `example.com/*` and `example.com/*/articles` valid, while `*.example.com` and `ex*.com` are invalid. The API rejects invalid domain formats at request time with a 400 `invalid_request_error`.